**I've followed all the advice on names and descriptions for my recipe app's tools. At that point Claude's behavior is basically guaranteed and I can launch, yes?**

Good definitions help, but they are no substitute for checking. Testing tool interactions is its own recommended practice for the Claude API: verify that Claude uses your tools correctly in various scenarios before you rely on it.

For a recipe app with a search tool and a shopping-list tool, useful scenarios include a request that needs only search, one that needs both tools, one that needs neither, a vague request that omits a required value, and a case where a tool returns an error. In each run, look at whether Claude called the right tool and whether the inputs were right. A wrong call is a reason to revisit that tool's description and test again.